**What the first request of a web browsing task needs**

To get Claude navigating and clicking in a browser that your application runs, the opening Claude API request needs two ingredients. One is a user message whose task involves webpages, such as "Open example.com/docs and tell me how to get started." The other is a tool declaration that makes the browser actions available, which you may combine with additional tools if the task needs them. That declaration is the browser use tool's entry in the `tools` array, supported on models such as `claude-opus-5-6`:

```json
{"type": "browser_toolset_20260801"}
```